**I thought request headers and OAuth were either/or on a Claude custom connector. Our gateway needs a routing header, but users sign in with OAuth. Are we stuck?**

No, the two can be combined, including OAuth with your own pre-registered client credentials. Claude sends the request headers (fixed values you enter in the **Add custom connector** dialog) on every request to your Model Context Protocol (MCP) server, alongside the OAuth bearer token. Tunnels and gateways that need their own routing header are one use, and you can also verify where a request came from or pass additional client metadata.

There is one restriction: on an OAuth connection you can't configure `Authorization` as a request header, because OAuth uses that header.